**Requesting sender-constrained tokens from the MCP Inspector**

Sender-constrained tokens must be enabled for each server in the MCP Inspector, since the feature starts off. Pass `--dpop` in the CLI, run `mcpdo connect --dpop` with mcpdo, press **X** on the TUI's Auth tab, or use **Use DPoP (sender-constrained tokens)** under Server Settings → OAuth Settings on the web. In the catalog file, add:

```json
"oauth": { "dpop": true }
```

Every one of these switches on DPoP, specified in RFC 9449 and defined for MCP by a DPoP extension that is experimental.